The history store for a hotel staff-rostering assistant has a special path planned: keep readable advice from the consulting model, and figure out how to decode the scrambled kind before sending it back.

No decoding or special path is needed. The assistant uses the advisor tool (beta on the Messages API, header `advisor-tool-2026-03-01`), in which an executor model consults an advisor model. Later requests pass back the full assistant content with each `advisor_tool_result` block verbatim, and this works identically for any advisor model. With the newest Opus model, `claude-opus-5-6`, as advisor, the block holds the encrypted `advisor_redacted_result` variant. On the next request the server decrypts it and renders the advice into the executor's prompt.

```json
{
  "type": "advisor_tool_result",
  "tool_use_id": "srvtoolu_abc123",
  "content": {
    "type": "advisor_redacted_result",
    "encrypted_content": "EqQBCkYIBRgCIiQ5ZjE0N2M2OC0yYWIxLTRkZTktYjA3ZC1hZTUyMzkxYjhkMmU..."
  }
}
```